A school district administrator, Kwame, wants an agent to deactivate several hundred accounts of departed students. One wrong name would lock out a current student, so he has been approving the changes one at a time.

The Agent Skills pattern for batch or destructive operations like this is plan-validate-execute. An Agent Skill holds task instructions in `SKILL.md`, and with this pattern those instructions split the job into three stages. First the agent creates an intermediate plan in a structured format. Next it validates that plan against a source of truth, the authoritative record of what is correct. Only then does it execute.

Kwame's skill has the agent write the proposed deactivations to a JSON file and check that file against the enrollment roster with a validation script. If the check fails, the agent revises the plan and validates again. No account changes until the plan passes.